# Briefing: problem-solving habits in the math-olympiad skill

The math-olympiad skill in Anthropic's anthropics/claude-plugins-official repository prescribes habits for four moments in the work on a competition problem.

**On first reading.** Olympiad problems often have a trap easy reading, the skill notes, so its first step is an interpretation check. Claude writes down 2-3 ways to read the statement, tests each for triviality, and assumes the hard reading is almost certainly the intended one when another is easy. It declares its chosen reading and its reason. As evidence the skill cites the Aletheia case study: of 63 "technically correct" solutions, 50 solved the wrong interpretation.

**On starting.** Parallel solver agents are given different starting angles, described further in `references/solver_heuristics.md`:

- Work out small cases, testing past n=3.
- Look for an invariant or monovariant.
- Consider the extremal case.
- Try induction.
- Ask what symmetries exist.
- Work backwards.
- Drop a condition and see where the claim becomes trivially false.
- Generalize, following the inventor's paradox that more structure is sometimes easier.

**On meeting a short proof.** Generalizing also serves as a test. Claude pulls out the general lemma and tries 2×2 counterexamples against it. A false general form obliges Claude to identify what is special about the instance at hand.

**On getting stuck.** The second appearance of the same gap is a signal to step back, as the division into cases may be obscuring a unified argument. The skill remarks that "Three lines sometimes does what twelve pages couldn't." When nothing holds, it directs Claude to say "no confident solution", ranking an honest abstention above a confident wrong answer.